An internal dashboard at a bank's innovation lab lists employees' requests for higher Claude limits. When a reviewer switches the filter from pending to denied while on page two, the screen shows a 400 error.

The dashboard is reusing an old cursor. In the Claude Enterprise Admin API (public beta, for Enterprise organizations with usage credits enabled), `GET /v1/organizations/spend_limit_increase_requests` paginates through `page`, an opaque cursor copied from the previous response's `next_page`. That cursor must match the current `status[]` and `actor_ids[]` values. Otherwise the call returns 400 "page cursor does not match current query parameters".

The developer should send the same filters on every page and drop `page` whenever the reviewer changes them. A related error appears when the cursor came from another API version: 400 "page cursor was issued by a different API version; restart pagination". There too, listing begins again without `page`.